An engineer reviewing a self-hosted sandbox image for Claude Managed Agents, a beta feature, finds a credential inside it that belongs in a secrets manager. Nothing shows whether anyone copied it. The credential is `ANTHROPIC_ENVIRONMENT_KEY`, the environment service key that authorizes work queue polling and result submission. Suspicion is reason enough to act, so the engineer should revoke that key and create a new one right away. Silence from Anthropic proves nothing here: unusual usage patterns are detectable on Anthropic's side, while the compromise of a key is something Anthropic has no way to know.